**Is EFS setup on Google Cloud identical whether we use it ourselves or provide it to the businesses that buy our product?**

No, the two cases have different instructions. A company that offers Enterprise Frontier Safeguards (EFS) to its own customers follows the Google Cloud setup steps for platforms. Those steps take the place of the standard EFS setup for Google Cloud's Agent Platform, in which Cloud Storage buckets in your Google Cloud project hold encrypted copies of the prompts and responses that EFS covers. If the goal is to pass EFS on to the businesses you serve, start from the platform steps. EFS is in beta.